# Update semantics for Claude Tag Bundle credentials

The Claude Tag API (beta, Claude Enterprise organizations only) manages the credentials stored in a Claude Tag Bundle, which Claude uses to reach outside services from Slack. One update operation covers four kinds of change: a new secret, a new name, different hosts, or different paths.

Two rules decide what an update does. A field that the request omits is left as it was, so rotating a secret doesn't require resending the display name. A list that the request includes overwrites the stored list. If a credential allows `billing.example.com` and you want it to cover a second host too, the `allowed_hosts` list has to name both hosts, since sending only the new one would drop the original.

Certain changes can't be made alone. Adding a host is one of the updates that must carry the secret as well, and no response from the API contains the secret, so the caller needs its own copy.

Headers call for similar completeness. When you rotate a `bearer` credential with the Python SDK, `auth` should contain every header that the credential needs:

```python
import os
import anthropic

client = anthropic.Anthropic()
secret = os.environ["NEW_BILLING_API_KEY"]

client.beta.organization.claude_tag.bundles.credentials.update(
    "apc_01SvpyRQK3nN6eH9uhRA7n1q",
    bundle_id="capp_011CZkZjLP1cWxj5EtMmdgbq",
    auth={
        "type": "bearer",
        "headers": [{"name": "Authorization", "value": f"Bearer {secret}"}],
    },
)
```

This call leaves the name, hosts and paths untouched. Those retained hosts and settings, along with a token endpoint on a credential that has one, govern the new secret. Someone else may have altered them, so retrieve the credential and inspect it before rotating.